A bug-triage bot makes two calls for every new ticket: one opens a run, and a second sends the ticket text. When the worker crashes between them, the ticket never gets sent.

With Claude Managed Agents (beta), both steps fit in one request. CreateSession, which opens a run of a stored agent, accepts an optional `initial_events` array. The events are sent at creation, and the agent loop starts in the same call.

```json
{
  "agent": "agent_abc123",
  "environment_id": "env_abc123",
  "initial_events": [
    { "type": "user.message", "content": [{ "type": "text", "text": "Triage ticket: login page hangs." }] }
  ]
}
```

The array holds at most 50 events, each a `user.message` or `user.define_outcome`. Validation is all-or-nothing, so one invalid event fails the whole set and the valid ones are not accepted separately. Requests carry the header `anthropic-beta: managed-agents-2026-04-01`.